**Reading a server log: four connector sign-ups that didn't finish**

These made-up lines come from a product's own authorization server. The product offers sign-up from its Claude connector using signing in with Claude (beta). "Saved" marks the moment the server stored Claude's authorization request, and "sign-in" is the server's own request to `auth.claude.com`.

```text
A 09:02 saved   09:03 sign-in returned access_denied   09:03 login page shown
B 09:10 saved   09:11 sign-in failed                   09:11 retry offered
C 09:15 saved   09:52 allow clicked                    09:52 no redirect
D 09:40 callback, state not found                      09:40 local error page
```

**Line A.** An `access_denied` from the sign-in request doesn't end anything yet. The server kept Claude's request and showed its login page with a way to cancel. Only a cancel would trigger the `error=access_denied` redirect. A decline on the server's own permission screen would look different in the log: an `error=access_denied` redirect to Claude's `redirect_uri`, with Claude's `state`, and no login page first.

**Line B.** The failure was something other than `access_denied`, so the person was invited to try again. Claude's request stayed saved here too.

**Line C.** Thirty-seven minutes passed, which is over the 30-minute limit. Claude refuses a redirect that late, so the server skipped it and asked the person to connect again from Claude.

**Line D.** "Not found" is correct only if the server checked two places: saved Claude requests and flows that the product itself started. With no match in either, the browser belongs on an error page on the product's site. A missing or wrong `iss` on the callback would have produced the same ending.